**Where guardrails run in merchant-mcp-server**

merchant-mcp-server, the reference MCP server for the hosted merchant agent in Anthropic's anthropics/commerce-agents repository, runs its guardrails at two points. The first is when the backend stages a change, which involves `ChangeLedger` in the `merchant_agent.changes` module. The second is `check_apply_change`, found in `merchant_agent.gates`. A list of what the executor enforces is kept in the repository's `docs/safety.md` file.